**Following one secret from creation to storage**

Suppose someone creates a vault credential for an agent on a self-hosted Claude Managed Agents server. Where its secret ends up depends on one part of the server's settings file.

If the file has no `secret_store` section, the secret stays in the server's database, which is the default. If the section is present, it selects one of four external systems: AWS Secrets Manager, Google Cloud Secret Manager, Azure Key Vault, or HashiCorp Vault. The server then writes the secret of each new vault credential to that system, under a name that begins with the `prefix` you reserved for the server, such as `cma-server/prod/`. What remains in the database is a reference to the secret and not its value.

The write needs permission. The server should act as one identity toward the secret manager, and that identity should reach only the prefix. The release archive's `iam/` directory has one file for each system, and the files are used in different ways:

| System | File in `iam/` | What you do with it |
|---|---|---|
| AWS Secrets Manager | `aws-secrets-manager-policy.json` | Fill in the placeholders and attach the policy to the identity that the server runs as |
| HashiCorp Vault | `hashicorp-vault-policy.hcl` | The same two steps as for AWS |
| Google Cloud Secret Manager | `gcp-secret-manager-role.yaml` | Run the commands in its comments |
| Azure Key Vault | `azure-key-vault-role.json` | Replace `SUBSCRIPTION_ID`, create a custom role, and assign it on the key vault to the server's identity |

Azure is the exception to prefix scoping. Its roles cover an entire key vault, so the deployment needs a key vault of its own that uses Azure role-based access control.